**Keeping MCP bundle unpacking inside the plugin**

When Claude Code unpacks a plugin's MCP bundles, a link in the wrong place could redirect the write to a location outside the plugin. To catch this, `claude plugin validate` raises an Error, attributed to the marketplace entry's `source`, and tells the maintainer to delete the link. The check applies in two situations: the plugin ships a link where the folder itself would be, or it ships a link somewhere inside that folder. The folder in question is `.mcpb-cache`.